Whenever a new AI model is announced, pharmacologist Noor scans the published scores and still can't tell whether it would handle her dose-response work any better. The Claude Academy course AI Fluency for Scientists (beta) starts from this problem: new models come out often, and their public scores say little about your own work. In the part titled "Set benchmarks for the progress that matters to you," learners build their own five-task benchmark, a repeatable way to measure whether AI is getting better at the tasks they care about. They also decide in advance what they will do when it is. With her benchmark in place, Noor can tell in minutes whether a newly released model is better at her work.